An MCP server whose domain has its own URI scheme can keep that scheme for its Agent Skills instead of switching to `skill://`. The URI `github://owner/repo/skills/refunds/SKILL.md` is a valid skill address: its directory path finishes with the skill name `refunds`, and the file name `SKILL.md` is spelled out. Those two structural rules bind every scheme equally. Such skills are enumerated by `skills/list`, the method that returns a server's skills, like any others. The allowance comes from SEP-2640 (MCP Skills Extension, created 2026-04-23), under which no scheme is privileged.